**Comparison: Axes That Recur Across Industries in the Market Researcher's 2x2 List**

The Market Researcher agent plugin in Anthropic's anthropics/financial-services repository has a competitive-analysis skill, and that skill's Frameworks Reference (`references/frameworks.md`) names common axis pairs for a 2x2 matrix, a four-quadrant grid built from two dimensions. Four of its industry entries share ideas with one another when read side by side.

| Industry | First pair | Second pair |
|---|---|---|
| Technology/SaaS | Product breadth × Customer segment | Integration depth × Geographic reach |
| Financial Services | Product complexity × Customer sophistication | Scale × Specialization |
| Healthcare | Care setting × Payer mix | Technology enablement × Service breadth |
| Industrial | Customization × Scale | Geographic scope × Vertical focus |

**Scale** is listed for two industries. Financial Services pairs it with specialization, and Industrial pairs it with customization.

**Geography** also turns up twice, in slightly different wording. Technology/SaaS uses geographic reach, crossed with integration depth. Industrial uses geographic scope, crossed with vertical focus.

**Breadth** applies to products in one entry and to services in another. Product breadth goes with customer segment for Technology/SaaS, whereas service breadth goes with technology enablement for Healthcare.

**The customer** is named on an axis in two entries. Customer segment belongs to Technology/SaaS, and customer sophistication belongs to Financial Services, where it is crossed with product complexity.

Healthcare's first pair, care setting × payer mix, stands apart, since neither of its terms appears in the entry for any other industry.